After a 401 error from the Claude API, a developer inspecting the response headers finds no workspace ID, because the request failed before authentication completed. Any failure at that stage has the same result. An Admin API request also returns without a workspace ID, for a different reason: its credential doesn't resolve to a workspace. These are the two conditions under which the Claude API omits the `anthropic-workspace-id` response header.